**Q: I keep ending up on government data sites like data.gov and open.canada.ca for my research. Is there anything in the Claude marketplace for browsing those?**

Yes. CKAN MCP Server is a plugin in the Claude marketplace for exploring open data portals that are based on CKAN. Its tagline reads "Explore open data portals based on CKAN (dati.gov.it, data.gov, open.canada.ca, ...)", so both of the sites you use appear by name, along with dati.gov.it. The ellipsis at the end marks those three as examples of CKAN-based portals rather than a complete set. The plugin's page is at claude.com/marketplace/plugins/ckan-mcp-server, and it carries an "Add to Claude" link.